Rashid, a purchasing manager, installs the Operations plugin from Anthropic's knowledge-work-plugins repository and looks for a ready-made link to the system his company buys through. He finds included servers for calendars, chat, email and several other kinds of tool, but nothing for purchasing.

He has not missed anything. Procurement, which the plugin's files write as the placeholder `~~procurement`, is the only one of the plugin's eight categories with no included MCP server. Three products are listed as options that a user can connect: Coupa, SAP Ariba and Zip. The placeholder stands for whatever tool the user connects in the category, and any MCP server in that category works. If Rashid's company uses Coupa, he connects an MCP server for it himself, and `~~procurement` then refers to Coupa. The plugin's README adds that all its commands work standalone when the user provides context and details.